With every session finished, a hotel group's engineer is ready to take down the sandboxes behind its concierge agents. The cluster has several environments, and he wants a repeatable sequence rather than deleting pods by hand.

For self-hosted Claude Managed Agents on Kubernetes, the sequence begins with the dispatcher, the component that manages sandboxes. Scale it to zero, wait for its running pods to go away, and then end the sandbox pods:

```bash
kubectl -n cma scale deployment cma-dispatcher --replicas=0
kubectl -n cma wait --for=delete pod -l anthropic.com/role=dispatcher \
  --field-selector=status.phase=Running --timeout=2m
kubectl -n cma delete pod -l anthropic.com/role=sandbox
```

He repeats the three commands for each environment and changes only the namespace after `-n`. The servers stay up during this step, because sandboxes stopped without a running server lose unsaved memory store files.